**Q: I just got access to Claude and want to start using it for my research. Should I dive in and upload my project files, or is there something to do first?**

There is a step to take first. The Claude Academy course AI Fluency for Scientists (beta) advises developing a plan before you give an AI your work, and that plan covers two questions. One is how you will collaborate with the AI. The other is what data you feel comfortable sharing with it.

The course calls this stage "Lay the groundwork." By the end of it, you understand different approaches for collaborating with AI and have rules for what you want to share.